**Running SDK code without passing a key**

A program built on a Claude SDK can authenticate to the Claude API with no API key supplied, provided the developer has signed in through the `ant` command-line tool beforehand. The SDK uses the signed-in credentials automatically, and so do later `ant` commands. The exception is an environment where `ANTHROPIC_API_KEY` is set, in which case the sign-in is not used this way. The command that establishes these credentials is:

```bash
ant auth login
```